**Q: The TypeScript MCP weather server already defines output schemas, so why does it also have `formatAlert` and `formatPeriod`? They look redundant to me.**

They do a different job. In the Model Context Protocol (MCP) weather server tutorial (TypeScript MCP SDK 2.0.0 or higher), output schemas tell clients what shape of data to expect, whereas the formatting helpers turn the structured data into text for the model to read. Each helper builds labeled lines and joins them with `"\n"`. `formatAlert` produces `Event:`, `Area:`, `Severity:`, `Description:` and `Instructions:` lines. `formatPeriod` handles one forecast period, where `Forecast` is the type derived from the forecast output schema with `z.infer`:

```typescript
function formatPeriod(period: Forecast["periods"][number]): string {
  return [
    `${period.name}:`,
    `Temperature: ${period.temperature}°${period.temperature_unit}`,
    `Wind: ${period.wind_speed} ${period.wind_direction}`,
    `Forecast: ${period.detailed_forecast}`,
  ].join("\n");
}
```